Dev, a site reliability engineer, sees in his logs that a Claude Code command was rejected, and he wants to know which model response asked for it.

From Claude Code v2.1.310, the OpenTelemetry event `claude_code.tool_decision`, which records each tool permission decision as an accept or a reject, carries a `request_id` attribute. It is the ID of the API response that contained the tool call, or that contained the Code Mode code that made the call. Values look like `"req_011..."`. Dev can use it to join the decision to that response's API events, such as `claude_code.api_response_body` when `OTEL_LOG_RAW_API_BODIES` is set.

His query must tolerate missing values. The attribute is absent when the response had no request ID, and when no API response contained the call or its code. A join that requires a match would drop those decisions.